**Q: Sometimes I only want to ask the claude-cookbooks research agent one thing and be done. Do I have to start the whole web server for that?**

No, the `claude_agent_sdk/hosting/` directory offers two execution paths:

```
server.py      ← FastAPI + SSE server (the hybrid path)
run_once.py    ← ephemeral path: one prompt, print result, exit
entrypoint.sh  ← dispatches: ephemeral run vs. start server
```

For a single question, `run_once.py` is the fit. It is the ephemeral path, which takes one prompt, prints the result and exits. `server.py` is the hybrid path, a FastAPI server that streams its replies with SSE (server-sent events). The script `entrypoint.sh` dispatches between the two, either doing an ephemeral run or starting the server.